**A `400` naming an unrecognized tool schema field**

A Claude Code request that fails behind an LLM gateway with a `400` naming an unknown field in a tool schema usually lost its beta header on the way while the body arrived intact. Two fixes exist: make the gateway pass header and body together, or set `CLAUDE_CODE_DISABLE_EXPERIMENTAL_BETAS=1`. The fields involved are Claude Code's beta tool fields, which depend on tool-related beta headers and include `strict` and `defer_loading`.